**Q: Besides the role ARN, what else can I put under `assume_role` in the Claude apps gateway? Is any of it mandatory?**

Two more keys exist, and both are optional.

`external_id` is sent as the external ID on every `sts:AssumeRole` call. Set it when the role's trust policy requires one, and quote the value if it's all digits.

`session_name` takes `email` or `sub` (the user ID) and gives each developer their own assumed-role session, which is how AWS costs get attributed per developer. Left unset, every request uses one session named `claude-apps-gateway`.

```yaml
    assume_role:
      role_arn: arn:aws:iam::222222222222:role/claude-gateway-bedrock
      external_id: ${BEDROCK_ROLE_EXTERNAL_ID}
      session_name: email
```

The block goes on an Amazon Bedrock upstream in `gateway.yaml` and needs a gateway running Claude Code v2.1.281 or later.